Tomasz keeps his logistics company's internal catalog of software up to date, and one column records whether the company can hold the keys that encrypt its data in each tool or whether the vendor holds them. He reaches the row for work produced in Claude and does not know what to enter.

Anthropic's changelog answers it. In the announcement that Claude Docs, Claude Slides, and Claude Design had come out of beta, Anthropic wrote that "Artifacts now support customer-managed encryption keys." A customer-managed encryption key is one that the customer controls rather than the provider. The support arrived in the same release as two other artifact changes: admins choose which artifact templates their organization uses, and users can share outside their organization if their admin allows it. In his catalog, Tomasz can record that Claude artifacts support customer-managed encryption keys.